**Q: Plain `ws://` should be fine for my plugin's WebSocket MCP server as long as I send an auth header, right?**

Not according to the plugin-dev toolkit's reference on MCP (Model Context Protocol) server types for Claude Code plugins. Its first best practice for WebSocket servers is "Use WSS (secure WebSocket), never WS", so the URL should start with `wss://`.

Four more practices follow it. Implement heartbeat/ping-pong, and handle reconnection logic. Buffer messages while the connection is down, and set connection timeouts. Note that the `type` field in the configuration is still `"ws"`; the secure scheme appears in the `url`, as in `wss://mcp.example.com/ws`, an example address.